# Six mistakes to avoid when an MCP tunnel token leaks in Claude Enterprise

**Skipping the opening checks.** The standard leak steps come after two checks made in order. First, a tunnel page showing a **Beta** badge or a **Beta token**, or missing the **Connect tokens** section, calls for the research preview tunnel response. Second, possible exposure of both setup and connect tokens, or of anything else (stored keys, a host, an Owner's account), means checking when to respond to a compromise.

**Retrying a failed revoke indefinitely.** After two failed attempts to revoke the token, the team switches to the procedure for a compromised MCP tunnel.

**Waiting for connections to close.** Once a connect token is revoked, the response moves on without waiting for its open connections to end.

**Listing only running installs.** The engineer prints the certificate authority (CA) fingerprint of every install of the tunnel. Stopped installs count, and so do installs that share a cluster or host. An added host uses the CA of its first host.

**Printing from the wrong place.** Each Helm install is queried with its own name and cluster context, and each Docker Compose install from its own deployment directory. Helm commands default to `values.yaml` and the name `mcp-tunnel` unless a step says otherwise. An install created under another install name puts that name wherever `mcp-tunnel` appears.

**Stalling because the deployment tool isn't Helm.** Installs managed with Argo CD or `kubectl apply`, Kustomize included, follow the Helm instructions wherever no tool-specific ones exist.